**`app.registerTool` comes before `app.connect()`**

`app.registerTool`, from the MCP Apps SDK, registers an app tool, a tool Claude can call to change an open MCP App. Call it before the script calls `app.connect()`. That order makes the view, one rendered instance of the app's UI in Claude, declare the `tools` capability when it connects. The function needs `@modelcontextprotocol/ext-apps` 1.7.0 or later. In TypeScript, the order looks like this:

```ts
const app = new App({ name: "Shopping list", version: "1.0.0" });

// app.registerTool(...) calls go here

await app.connect();
```